**Five-minute cache lifetime for workflow agents**

Five minutes is how long the prompt cache of a Claude Code workflow agent holds by default, even for people on a Claude subscription. Agents spawned by a dynamic workflow script send requests that aren't part of the main conversation's cache TTL bucket, the grouping that sets how long the conversation's cache lives. If you want their cache to survive for an hour, and accept that 1-hour cache writes are billed by the API at a higher rate, change `subagentPromptCacheTtl` to `1h`.